# Timeline: From Plugin Install to a Locked-Down Discord Bot in Claude Code

This sequence begins once a Discord bot exists, its token has been copied, and it shares a server with you. It follows the default pairing flow of the Claude Code Discord plugin for a single-user DM bot.

**First session, install.** Run `claude`, then enter:

```
/plugin install discord@claude-plugins-official
```

**First session, token.** Pass the bot token to the plugin's MCP server:

```
/discord:configure MTIz...
```

The command writes `DISCORD_BOT_TOKEN=...` into `~/.claude/channels/discord/.env`. Writing that file by hand also works, as does setting the variable in the shell environment. The shell value takes precedence.

**Relaunch.** Exit the session and start another with the channel flag, without which the server won't connect:

```sh
claude --channels plugin:discord@claude-plugins-official
```

**Second session, pairing.** With Claude Code running, send the bot a DM on Discord. It answers with a pairing code, which you enter in Claude Code:

```
/discord:access pair <code>
```

Should the bot stay silent, check that the session was started with `--channels`.

**After pairing.** Your next DM reaches the assistant.

**Final step, lock it down.** The default access policy, `pairing`, exists to capture IDs. Once you are in, move to `allowlist` so that strangers don't receive pairing-code replies. Either ask Claude to make the change or run it directly:

```
/discord:access policy allowlist
```